**The benefit and the cost of one shared shell for Claude's bash tool**

An application implementing the Claude API bash tool (`bash_20250124`) keeps a single bash process alive across Claude's tool calls. That design has a gain and a matching hazard.

*The gain is continuity.* Environment variables and the working directory outlast the command that set them. If Claude requests `cd /tmp`, then `echo 'Hello' > test.txt`, then `cat test.txt`, the final command is still in `/tmp` and finds the file.

*The hazard is a shared point of blockage.* A pipe to a live process never signals end-of-file, so the application prints a unique sentinel line after each command and reads until it shows up. A command that never finishes, such as one awaiting input, withholds that line, and the session stays blocked forever. Hence every command gets a deadline.

In Python, given a `session` object whose `process` is the shell (launched with `start_new_session=True`), whose `execute_command` runs a command and whose `restart` launches a new shell:

```python
import concurrent.futures
import os
import signal


def execute_with_timeout(session, command, timeout=30):
    with concurrent.futures.ThreadPoolExecutor(max_workers=1) as pool:
        future = pool.submit(session.execute_command, command)
        try:
            return future.result(timeout=timeout)
        except concurrent.futures.TimeoutError:
            os.killpg(session.process.pid, signal.SIGKILL)
            session.restart()
            return f"Error: command did not finish within {timeout} seconds"
```

The normal path hands back the output from `future.result`. On the timeout path, reached after 30 seconds unless another value is passed, the kill targets the process group, so the shell dies together with everything the command started. The returned message belongs in a `tool_result` marked with `"is_error": true`.